A volunteer maintaining a GTK app for a community radio station wants to show a guest's video beside the audio controls. He has frames coming from the Zoom Video SDK on Linux and asks how to draw them without touching the interface from the wrong thread. The partner-built Zoom plugin in anthropics/knowledge-work-plugins covers this in its Video SDK for Linux architecture guide: use the GLib main loop for thread safety. The renderer implements `IZoomVideoSDKRawDataPipeDelegate`, the interface that receives raw frames, and inside `onRawDataFrameReceived` it calls `g_idle_add` to marshal the `YUVRawDataI420*` frame to the main thread.

```cpp
class GtkVideoRenderer : public IZoomVideoSDKRawDataPipeDelegate {
    void onRawDataFrameReceived(YUVRawDataI420* data) override {
        // Marshal to main thread
        g_idle_add([](gpointer user_data) {
            YUVRawDataI420* data = (YUVRawDataI420*)user_data;
            // Update GTK UI safely
            return G_SOURCE_REMOVE;
        }, data);
    }
};
```

The GTK interface is updated inside that callback, which then returns `G_SOURCE_REMOVE`.